Code on Claude Opus 4.5 has three groups of extra steps to complete before it is ready for Claude Fable 5.2, because that model falls under "4.5 or earlier", "4.6 or earlier" and "4.7 or earlier" alike. The groups stack this way for any older Claude Opus model. The 4.7 group reaches all of them, and it drops any beta header for the context window. It also changes how instructions get updated partway through a Messages API conversation: rebuilding the history gives way to a mid-conversation system message.